A freelance developer works for three clients and has a browser full of overlapping sessions. Today's job is configuring safeguards for a car-rental company's internal fleet-damage assistant, and the settings she opens belong to a different client.

Setting up Enterprise Frontier Safeguards, in beta on Claude Platform on AWS, requires the Admin role in the Claude Console, and that role comes through AWS. She opens the **Claude Platform on AWS** service page in the AWS Console, selects **Admin**, and clicks **Sign in**. Doing this before following any Claude Console link matters, because a link such as https://platform.claude.com/settings/workspaces opens in whatever Anthropic organization the browser is currently signed in to. Signed in through the car-rental company's AWS Console, she lands in the right organization.